Pruning spent reminders from a Claude API transcript saves no input tokens and harms the prompt cache, provided the reminders were sent as one-turn system messages. After rendering once, each copy consumes no input tokens, yet it continues to count toward the prefix, so deleting it causes a cache miss from there on. New copies are simply added after the old ones. This behavior comes from `clear_at: "next_user_message"` on a `role: "system"` message, part of the beta `mid-conversation-system-clear-at-2026-08-21`.